Signing in with Claude (beta) lowers drop-off at sign-up, because a new user reuses an existing Claude account and doesn't create a separate login for the developer's service. It also gives that user one login everywhere. The account works from the developer's connector in Claude and from the developer's app or website.